A support team lead notices that one of her agents has started updating tickets through Claude. Two questions come to mind: can the agent now touch projects he normally has no access to, and is there any record of what was done?

For the Atlassian connector, which is Atlassian's Rovo MCP Server, the Claude marketplace listing answers both. First, "Every action runs with your existing Atlassian permissions," so the agent working through Claude acts with the same Atlassian permissions he already holds. Second, "every tool call is recorded in your organization's audit log." A call to editJiraIssue or transitionJiraIssue, for example, leaves an entry there. If the lead wants to look back at the activity, the organization's audit log is where those tool calls are recorded.